**Finding the stored request and response of a flagged message**

What was sent to Claude and what came back are two levels down in a Get Review Item response (beta Compliance API, `GET /v1/compliance/review/items/{item_id}`). They are the `request` and `response` members of a `content` object typed `create_message`. If no content is returned, the sibling `content_unavailable_reason` explains why, with `not_captured` or `stored_copy_unavailable`. Alongside those two sit `message_id` and `model`, the model that the call named. The object that groups all four, marked `"type": "message"` for a message, is `details`; code should tolerate unfamiliar types there.